Claude's token counting endpoint (`messages/count_tokens`) can count PDFs, provided they are base64-encoded inside a `document` block. The PDF requirements match those of the Messages API. One difference from message creation concerns where the document comes from: token counting doesn't support `url` or `file` document sources, even though the Messages API accepts them, and it returns an `invalid_request_error` for such blocks.